`http://127.0.0.1/callback` is the usual redirect URI for terminal login to a self-hosted Claude Managed Agents server, the flow in which developers sign in through an identity provider to use the `ant` CLI. The administrator sets it on a native ("public") application registered in that provider. The same application has no client secret and uses the authorization code grant with PKCE. This URI does not suit every provider: Microsoft Entra ID, and any provider that requires a port in the redirect URI, needs a different one.